**Finding a first-request walkthrough for Claude in a Google Cloud project**

Anyone looking for a walkthrough of a first Claude request through a Google Cloud project will find two, and the right one depends on who operates the service. The request formats differ: one places `model` in the request body, and the other places `model` in the URL. When Anthropic is the operator, the guide to follow is Claude Models on Google Cloud (Anthropic managed). When Google is the operator, the separate guide named Claude Models on Google Cloud (Google managed) applies.